An advisor could later look through their history in CAISey, CAIS's assistant, and find a thread they have no memory of starting. To keep that from being a surprise, Claude is instructed during onboarding to tell the advisor that it put the example question to CAISey and that the question now sits among the advisor's own CAISey threads. This instruction is part of the CAIS onboarding rules in Anthropic's Claude for Financial Advisors plugin.